**A 45-minute course on delegating tasks in Claude Code**

Learners who want to study how to delegate tasks to Claude Code subagents, which are assistants that work separately in their own context windows, can take a 45-minute course on Claude Academy. The material is divided into 4 lessons, and finishing it earns no completion badge. The course is titled "Introduction to subagents".